**I'm new to OIDC. If a token comes from the issuer I registered with Anthropic, doesn't that prove it's from my pipeline?**

Not when other people use the same issuer. A hosted CI service's issuer, for instance, issues tokens for many customers. A Claude API Workload Identity Federation rule on such an issuer accepts tokens from every one of those customers unless it names something of yours on that platform: your organization, project, or repository. Each rule on the issuer needs that restriction.

The API does reject such open rules on certain shared issuers, with GitHub Actions and GitLab.com as examples. Don't assume any other issuer gets that protection; write the restriction yourself. On GitHub Actions, the `repository_id` claim is the way to identify your repository.